**Q: Does Claude Code ever send a developer's cloud access token to our telemetry endpoint?**

Yes, in one setup that you choose in the Enterprise Admin Console. Claude Code sends the developer's Google Cloud or Azure access token to your OpenTelemetry collector when all of these hold:

- Your organization uses in-app Workforce Identity or Entra ID sign-in, where Claude Code itself signs developers in to the cloud provider.
- **Collector authentication** is set to **Reuse the inference credential**.
- The developer runs Claude Code 2.1.345 or later.

While developers still use their own credentials, your collector gets no token. That is the case, for example, when the sign-in flow is `broker` and you haven't yet allowed browser sign-in in place of the broker.